**Q: My parser expects the skill analytics call to return a plain JSON list. Will that work, and how do I tell when I've fetched everything?**

A plain-list parser won't work, because a successful (200) response from the Claude API's Get Skill Usage endpoint (`GET /v1/organizations/analytics/skills`) is a JSON object with two top-level fields. The rows are in `data`, an array of per-skill usage entries. The other field, `next_page`, is an opaque cursor for the next page. When `next_page` is null, no more results remain. A final page looks like this, with its row shortened to one field:

```json
{
  "data": [{ "skill_name": "skill_name" }],
  "next_page": null
}
```

The endpoint is for Claude Enterprise organizations and needs an API key with the `read:analytics` scope.